Oncall work keeps needing three pictures: where the wall-clock time of one identified thing went (stalled, slowed down or just long), how one metric moved over time as a rate against an incident window and threshold, and how traffic in compared with traffic out at each boundary, with the change split by source→destination. These are the time chart, the volume graph and the ingress/egress graph. Their shapes, though not their data, which comes from whatever the session can read, are fixed in `references/charts.md` of Anthropic's claude-tag-oncall plugin in anthropics/claude-tag-plugins on GitHub.